To make a Claude Enterprise MCP tunnel image trust your forward proxy, its CA certificate has to land at `/etc/ssl/certs/forward-proxy-ca.crt` inside the image. One build file does this for either `tunnel-gateway` or `tunnel-client`, since the base image arrives as an argument:

```dockerfile
# check=skip=InvalidDefaultArgInFrom
ARG IMAGE
FROM ${IMAGE}
COPY --chmod=644 forward-proxy-ca.crt /etc/ssl/certs/forward-proxy-ca.crt
```

Save these four lines beside the certificate file as `Dockerfile`.